**Reading the "not yet set" line**

Gideon, a freelance analyst, installs a reporting plugin by running `claude plugin install` in his shell. The install finishes, but the output ends with a line about unset options, and he wonders whether something failed.

A shell install of a Claude Code plugin doesn't prompt for `userConfig` values, the settings a plugin declares. If options remain unset, the command can print:

```text
N userConfig options not yet set — run /plugin configure <plugin>@<marketplace> in Claude Code, or pass --config KEY=VALUE.
```

`N` is the number of unset options the line counts. When any of them is required, `(M required)` follows `not yet set`.

Gideon can take either route the message names: run `/plugin configure <plugin>@<marketplace>` inside a Claude Code session, or pass `--config KEY=VALUE` to the install command. When every option is set, the install output carries no `not yet set` line.